**Questions and answers: results that need special handling in the TypeScript Agent SDK**

*Why did an `SDKResultMessage` arrive when my app sent nothing?*
The SDK can inject a synthetic follow-up turn, such as one for a finished background task. Its result carries `origin: { kind: "task-notification" }`. The same kind marks cloud scheduled tasks whose trigger fired and server-verified messages from your other sessions, each of which adds a `subkind`.

*Can I hide every `task-notification` result?*
Checking `kind` is the way to tell injected follow-ups from answers to your prompt before you route or suppress anything. It isn't enough on its own if your application declares scheduled runs, because their results have `kind: "task-notification"` as well.

*Three background tasks finished, and two results are empty. Is that a bug?*
No. Claude Code can answer completions that are queued together in a single turn, while still producing one result per completion with the `task-notification` origin. If it answers three together, the first two results are empty with `num_turns: 0`, in order, and the third carries the turn that answers all three.

*What does `stop_reason: "tool_deferred"` mean?*
A `PreToolUse` hook returned `permissionDecision: "defer"`. The pending tool's `id`, `name` and `input` are in `deferred_tool_use`. Show the request in your own UI, then resume with the same `session_id` to continue.

```typescript
function inspect(message: SDKResultMessage) {
  if (message.subtype === "success" && message.deferred_tool_use) {
    console.log("pending tool:", message.deferred_tool_use.name);
  }
  if (message.origin?.kind === "task-notification") {
    console.log("notification result, turns:", message.num_turns);
  }
}
```